**The wildcard name an MCP tunnel certificate must carry**

For a tunnel whose domain is `abcd1234.tunnel.anthropic.com`, the proxy's server certificate has to name `*.abcd1234.tunnel.anthropic.com`. This wildcard is a certificate requirement of MCP tunnels, a research preview feature of Claude Platform. When installing manually with Docker Compose, you supply it through the extension file `data/tls.ext`, generated with the shell variable `TUNNEL_DOMAIN` expanded to your domain:

```
subjectAltName = DNS:${TUNNEL_DOMAIN},DNS:*.${TUNNEL_DOMAIN}
authorityKeyIdentifier = keyid,issuer
extendedKeyUsage = serverAuth
```

The first line, which holds the wildcard, is the Subject Alternative Name (SAN) extension.